A veterinary reference app answers questions about drug doses and toxic plants. Its maintainer is choosing among Claude Fable and Claude Mythos versions and has one requirement: a declined question should reach another model without retry code.

That requirement points to server-side fallback, a beta Messages API feature that reruns a refused request on a fallback model in the same call. It works only on select models. Five Fable and Mythos versions are listed:

- Claude Fable 5.2 (`claude-fable-5-2`)
- Claude Fable 5.1 (`claude-fable-5-1`)
- Claude Fable 5 (`claude-fable-5`)
- Claude Mythos 5.2 (`claude-mythos-5-2`)
- Claude Mythos 5.1 (`claude-mythos-5-1`)

With any of these, the app sets `fallbacks` and sends the `server-side-fallback-2026-07-01` beta on the Claude API or on Claude Models on Google Cloud (Anthropic managed). For a model or platform that isn't listed, client-side fallback, where the SDK does the retry, is the option to use.